**Does GitHub access have its own data handling status for HIPAA?**

Mounting a repository or pushing a branch falls under the same rule as everything else an agent does in Claude Managed Agents. No sub-feature of this beta product is treated differently, and GitHub access shares the product-wide status. For the applicable endpoints, `/v1/agents`, `/v1/sessions` and `/v1/environments`, that status reads "Not eligible" for HIPAA.